**Q: I noticed `compartment_id` on my `anthropic_beta_workspace` resource. I assume I have to put it in my encryption key's configuration whichever cloud holds the key. Is that right?**

A: No, it depends on the cloud. In the Anthropic Terraform provider, `compartment_id` is a read-only attribute that identifies the Workspace's encryption compartment. You use it when you configure an AWS KMS customer-managed encryption key (CMEK) that isn't bound to a user profile. In that case, reference the value in the KMS key-policy condition so that the key is scoped to this compartment.

On GCP and Azure, Anthropic enforces the compartment binding automatically, so the key configuration there does not need to reference `compartment_id`. The CMEK integration guide describes the required key configuration.